After an organization uploads its brand assets, Claude typically returns primary, secondary, and accent colors as a color palette, along with font families, sizes, and weights as typography. Buttons, cards, navigation elements, and other reusable UI patterns appear as components, while spacing, grid systems, and page structures appear as layout patterns. Together these make up the usual contents of the design system that standalone Claude Design at claude.ai/design generates for review.